With `input_type="query"`, Voyage AI places the prompt `"Represent the query for retrieving supporting documents: "` in front of the input text before computing its embedding (the vector that represents the text). With `input_type="document"`, the prompt it adds is `"Represent the document for retrieval: "`. For instance, the query "When is Apple's conference call scheduled?" is embedded as:

```text
Represent the query for retrieving supporting documents: When is Apple's conference call scheduled?
```

The prefix is added as a result of setting the parameter, so the caller sends only the original text.